An API key with the `write:claude_tag` scope has power over more than the credentials it created. In the Claude Tag API (beta, Claude Enterprise organizations only), such a key can update or delete Claude Tag Bundle credentials that people added outside the API, for example in claude.ai. Read-only credentials are the exception, as the API can't update or delete them. Keep the number of people who hold a key with this scope small.